**Access tokens, credentials and token lifetime in Claude Code workflows**

Access tokens and credentials get the same treatment as API keys: every sensitive value should be kept in GitHub Actions secrets instead of being written into the repository. Where a short-lived token is possible, it is the recommended choice. Both pieces of guidance come from the security best practices in the README of `anthropics/claude-code-base-action`, the Claude Code Base Action that runs Claude Code inside GitHub Actions.